Priya runs a small online violin school, and her students complain that they cannot see her finger positions clearly during lessons in her browser-based video app. She wants her camera to send a sharper picture.

The Zoom Video SDK for Web reference in the partner-built Zoom plugin (anthropics/knowledge-work-plugins) handles this with options passed to `startVideo()`. Setting `hd: true` starts video at 720p. Adding `fullHd: true` starts it in Full HD, 1080p. On the receiving side, `attachVideo()` subscribes to a participant's video at a chosen quality.

```javascript
// 720p
await stream.startVideo({ hd: true });

// 1080p
await stream.startVideo({ hd: true, fullHd: true });

// Subscribe at a specific quality
await stream.attachVideo(userId, VideoQuality.Video_720P);
```

Here `stream` comes from `client.getMediaStream()`, which only works after joining. The reference also says to always check HD support before enabling it, and `stream.isSupportHDVideo()` reports whether 720p is supported.